Post-call and Operate close out the seven-stage Zoom Phone lifecycle in the Zoom plugin's phone skill. Post-call, stage six, saves call notes or disposition, along with links to a recording or voicemail, which are optional. Operate, stage seven, tracks deprecations and applies updates to endpoint and event mappings. The Zoom plugin is a partner-built Claude plugin for Zoom integrations, found in Anthropic's knowledge-work-plugins GitHub repository.